**Q: Can I fake a Zoom event from the command line to check my local webhook handler?**

Yes, with curl. The testing guide in the Zoom plugin for Claude (Anthropic's knowledge-work-plugins repository) posts a mock `meeting.started` event to `/webhook`. The request sets three headers: `Content-Type: application/json`, `x-zm-signature` and `x-zm-request-timestamp`. The JSON body has `event` and a `payload`, which holds `account_id` and an `object` with `id`, `uuid`, `topic` and `host_id`. The values below are sample data.

```bash
LOCAL_WEBHOOK_BASE_URL="http://YOUR_DEV_HOST:3000"

curl -X POST "$LOCAL_WEBHOOK_BASE_URL/webhook" \
  -H "Content-Type: application/json" \
  -H "x-zm-signature: v0=test" \
  -H "x-zm-request-timestamp: $(date +%s)" \
  -d '{
    "event": "meeting.started",
    "payload": {
      "account_id": "abc123",
      "object": {
        "id": "123456789",
        "uuid": "abcd-1234-efgh",
        "topic": "Test Meeting",
        "host_id": "xyz789"
      }
    }
  }'
```